# How `allowedEgressHosts` limits the built-in browser in Claude Desktop 3P

Claude Desktop on third-party (3P) includes a built-in browser that Claude uses in tasks and Code sessions. Its site policy, `builtinBrowserDefaultDomainPolicy`, is either `allow` (the default) or `block`. A second key, `allowedEgressHosts`, also restricts the browser when it names specific hosts, and it limits what pages load and send as well.

**Interaction with the policy.** With `allow`, Claude can open only sites on the egress list. With `block`, the result depends on the version. From Claude Desktop 20.12914.0, every site in `builtinBrowserAllowedDomains` is open to Claude, even when the egress list omits it. Earlier versions require a site to be on both lists. Before devices update, an admin should remove unwanted sites from `builtinBrowserAllowedDomains` or add them to `builtinBrowserBlockedDomains`.

**Entries that count.** The browser disregards entries written as objects, so an egress list containing only objects places no limit on it. Adding the entry `"none.invalid"` makes such a list allow no site. Under `block` in 20.12914.0 or later, that entry leaves the sites in `builtinBrowserAllowedDomains` open, so the admin must also empty that list.

**The key's name.** The key was previously called `coworkEgressAllowedHosts`. That name is the one to use on a Claude apps gateway and before Claude Desktop 19.28495.0. An earlier version ignores the newer name, and the browser is then not limited to the listed hosts.

**What the list cannot stop.** A link, button, form, or script on an allowed page can still reach a blocked site, including one missing from the egress list. Some connections opened by a page's scripts aren't checked by Claude Desktop, so the same limit should also be enforced at the firewall or proxy.